**A pairing session about long batch outputs (Claude Go SDK)**

*Maya:* My overnight job asks Claude for book-length drafts. It uses the Message Batches API, the asynchronous route that costs 50% of standard prices. How high can `max_tokens`, the output cap on each request, go?

*Tom:* Up to 300,000, provided the batch enables the beta named `output-300k-2026-03-24` and the model supports it. Which model do your requests name?

*Maya:* `claude-opus-5-6`.

*Tom:* Then the beta won't help that job as written. Claude Opus 5.6 isn't a supported model for it, and neither is Claude Sonnet 5.6. You'd need a supported model first.

*Maya:* Say I switch to one. Where do I put the beta name? I'm calling `client.Messages.Batches.New` with `MessageBatchNewParams`.

*Tom:* That's the standard service. The Go SDK has a second one, `client.Beta.Messages.Batches`, and any batch needing a beta feature goes through it. Its creation struct is `anthropic.BetaMessageBatchNewParams`, and that struct is the one carrying `Betas`.

*Maya:* What type does `Betas` take?

*Tom:* A slice of `anthropic.AnthropicBeta`. For your case:

```go
params := anthropic.BetaMessageBatchNewParams{
    Betas:    []anthropic.AnthropicBeta{"output-300k-2026-03-24"},
    Requests: requests, // []anthropic.BetaMessageBatchNewParamsRequest
}
batch, err := client.Beta.Messages.Batches.New(ctx, params)
if err != nil {
    log.Fatal(err)
}
fmt.Println(batch.ID)
```

*Maya:* And my short classification batches, which use no beta at all?

*Tom:* Leave them on `client.Messages.Batches`. Only the long-draft job needs the beta service, with the `Beta` twins of the batch types.